**Limiting which folders users can mount to Cowork**

By default, Claude Desktop doesn't restrict the folders that a user can mount to Cowork. An administrator on a Team or Enterprise plan who wants to narrow that choice supplies one or more filepaths as a JSON array of strings in the policy key `allowedWorkspaceFolders`. Enterprise plan owners can alternatively reach this control through Organization settings, which is in beta.